Anthropic's guide "The AI investment firm" describes what Claude does after an exact calculation has been run as deterministic code, meaning a program that always gives the same answer for the same data. When the program flags a problem, such as a limit breach, Claude looks into it and explains which trades caused it. This belongs to the practice of having Claude write the code for calculations that must be exact.